**Why a Claude Desktop device reopens the console's configuration unprompted**

A device that was moved off the Enterprise Admin Console can launch on the console's configuration again with no question put to its user. Claude Desktop 2.37337.0 and later releases do this at the next launch when nothing in the profile holds the device where it is. (Expired or removed users get the organization's sign-in screen or a **Restart required** prompt instead.) To prevent it, keep a key that restricts the deployment mode in the profile, or keep `forceLoginOrgUUID` if the device moved to standard Claude Desktop.